Sustained delivery failure is the auto-disable trigger for Claude Managed Agents webhooks that depends on time. An endpoint that fails continuously for a sustained period is disabled with the reason `auto-disabled after sustained delivery failures`. Duration decides this, not the number of failed deliveries. Any single `2xx` response resets the window, which is why one flaky event cannot disable an endpoint. The disable is reversible from the Console, without replay of events emitted while it lasted.